Keeping a daily journal aloud, with Claude sorting the entries by theme, following mood over time and bringing back relevant earlier entries, is a proposed project named Personal Voice Journal. Asking a house "Is it cold enough to turn on the heater?" rather than issuing a plain on/off command illustrates a second proposal, the Voice-Activated Smart Home, which controls home devices through natural conversation. Developers find both suggestions in the ElevenLabs <> Claude cookbook, a voice assistant guide in Anthropic's claude-cookbooks repository.